To choose what to fix next in a piano-practice coach on the Claude API, a developer wrote a small script that ranks every eval case by how far its score fell last round. Several of the top entries belong to the test set.

The script leaks. In eval hill-climbing, `trajectory/scores.tsv` records how each case has moved across rounds, and the movement of test rows is held-out signal. Feeding it back into a change proposal undermines the test-set delta that is supposed to be the final result. The developer filters the file to train rows only, the ids listed in `_state.json.train_ids`, before picking focus cases, and passes just those rows to the analyzer subagent that proposes the change. The analyzer's prompt closes with the matching rule: "Do not reference test cases."